A security administrator at an engineering firm blocks a Slack connector for a contractor role and worries that a contractor could get around it by switching from the browser to the desktop app or Cowork.

Switching apps doesn't help. On Claude Enterprise plans, connector permissions set on custom roles are enforced on Anthropic's servers, so they hold on every Claude surface that routes connector traffic through Anthropic. They apply to members whose role is "Custom."

Claude on web and desktop gets full enforcement, and Claude Cowork, both cloud and desktop, behaves the same way. Blocked connectors are hidden, blocked tools are grayed out, and the personal approval menu offers only what the member's effective ceiling allows. That ceiling is the stricter of the organization-wide tool policy and the member's highest role grant. Connectors a member runs locally, and Cowork deployed on a third-party platform, fall outside these permissions.